**Found `SetExtraFields` in our codebase. What does it do, and is it safe to feed it anything?**

No: for security reasons, call it only with trusted data. `.SetExtraFields(map[string]any)` is a method on Anthropic Go SDK request structs that adds non-conforming fields, meaning fields that don't match the struct's definitions, to the request body. An extra field overwrites any struct field with a matching key, so whatever is in the map replaces the value that your code set under that key. That overwrite also lets you change a field's type. On an illustrative request struct `p`, where the API specifies `x` as an int, this sends a float:

```go
p.SetExtraFields(map[string]any{
	"x": 0.01,
})
```